**Timeline of an escape in Claude for Manufacturing's `ncr-writeup` skill**

In the `ncr-writeup` skill of Anthropic's Claude for Manufacturing plugin, an escape is a nonconforming part that reached a customer. The skill handles one in this order.

**Containment finds parts at a customer.** The escape is triggered the moment any suspect quantity is placed at `at_customer` or `installed_at_customer`.

**A contractual window is usually now open.** According to the skill, an escape usually starts a customer notification window, often 24 to 48 hours in automotive and aerospace. The skill treats missing it as a bigger problem than the defect itself. A defect is a quality event, whereas a missed notification is a breach, and the breach is what costs a plant its approved-supplier status.

**Claude drafts the notification immediately.** The draft is the next output after containment and is produced automatically, so no one has to remember it against a clock they are not watching. The skill ranks this as its single most valuable piece of automation.

**The deadline goes first.** Claude records `notification_deadline` as a timestamp with its time zone, computed from `found_at` plus the contractual window, and puts it at the top of the draft. If the window is not known, Claude says so, does not guess, and asks where the customer's terms are recorded.

**The body is filled in.** It gives the part, revision, quantity shipped and shipments involved, followed by the nonconformance in plain terms against the cited requirement. It states what the customer is asked to do, usually to quarantine the receipt and confirm whether any parts have been installed or shipped on. It also covers what the plant is doing, when the customer will hear next, and the nonconformance report (NCR) reference.